**More than 2,000 connectors and plugins**

More than 2,000 is the number of connectors and plugins that Anthropic said people could choose from in its changelog entry on a newly available marketplace. The count is stated as a lower bound and covers connectors and plugins together. That selection is found in Claude Marketplace, which also holds two other categories: Claude-powered agents and products, and service partners.